**New to Claude.ai. How do I get a paper and its spreadsheets into the chat?**

There are two ways. You can click the (+) button in the chat bar and browse through your files, or you can drag and drop the files into the chat box area. Either method works for the manuscript and for any additional data files you want analyzed. If your goal is to have Claude check the paper's statistics against its raw data, add both pieces: the manuscript (a PDF, for example) and the data files (XLSX, for example). Then write your request telling Claude what to verify.